The `/demand-draft` skill in the litigation-legal plugin of Anthropic's claude-for-legal repository sets a default for breach-of-contract demands over multi-delivery goods contracts under the Uniform Commercial Code (U.C.C.), meaning multiple shipments, lots or deliveries over time. It tells Claude to use the installment-contract framework of U.C.C. § 2-612, "substantial impairment of the value of the installment", rather than § 2-601's perfect-tender rule or § 2-711's single-delivery buyer's-remedies framework. A single-delivery breach uses § 2-601 perfect-tender framing, and the skill says not to conflate the two.